`api_request` events in Claude Code's OpenTelemetry data can show individual auto mode classifier requests. Filter for `"auto_mode"` in the `query_source` attribute to see them. The result can include other auto mode checks as well. This filter requires Claude Code v2.1.349 or later, and it applies when you use credentials such as an API key, cloud account, or Enterprise `/login` sign-in.